An administrator has added a new organization in Claude for Government for a regional office and is about to move all forty staff into it on Monday. Most of them haven't yet copied their old web app conversations.

He should test with one person first. The Claude for Government Web import, which copies a user's conversations and projects into Claude Desktop, isn't always enabled in an organization that an administrator adds. The safe order is to move a single person into the new organization and have them start an import. If Claude Desktop doesn't offer it, the administrator asks the agency's Anthropic representative to enable the import, and holds off on moving everyone else until that is done.